# Troubleshooting subagent limits in the Claude Agent SDK

These entries cover queries in which Claude spawns subagents (separate agent instances invoked through the Agent tool). They apply to TypeScript SDK v0.3.219 and Python SDK v0.2.127 and later, bundling Claude Code v2.1.219 or later.

**A `tool_result` block says `Concurrent subagent limit reached`.** The number of running subagents hit `CLAUDE_CODE_MAX_CONCURRENT_SUBAGENTS`, so Claude Code declined to spawn another. Claude gets this same block as the Agent tool's result. The default permits up to `64` at once, and you can change the value through the `env` option.

**A spawn returns `Budget limit reached`, or background subagents stop.** The query reached its spend cap, `maxBudgetUsd` in TypeScript or `max_budget_usd` in Python. At the cap, Claude Code refuses further subagents and stops background subagents that are still running.

**The result subtype is `error_max_budget_usd` and the cost exceeds the cap.** This is expected. A turn that reaches the cap ends with that subtype and a cost at or above the cap. A query that stays under it reports `success` and the estimated cost.

**An exception follows the final message.** A single-shot `query()` raises in Python, or throws in TypeScript, after it yields an error result. Wrap the message loop in try/except or try/catch. The result message carrying `subtype` and `total_cost_usd` reaches the loop first, so you can log it there.

**`PATH` is missing after setting `env` in TypeScript.** The TypeScript SDK replaces the subprocess environment with the option. Spread the current environment into it:

```typescript
env: { ...process.env, CLAUDE_CODE_MAX_CONCURRENT_SUBAGENTS: "5" },
```

Python code doesn't need this step, because the Python SDK merges `env` into the inherited environment.